**Access map: who needs what for the ZDR eligibility check**

Before a platform offers zero data retention (ZDR) to its end customers (its own customers) on the Claude models that Anthropic's eligibility check covers, several people and systems need the right access. This map helps an IT or platform owner file the requests together.

| Actor | Task | What it needs |
|---|---|---|
| Admin, organization on the Claude API | Reach the Platform Zero Data Retention terms | Sign-in at https://portal.anthropic.com/programs/platform-terms, then select the organization |
| Admin, platform using Amazon Bedrock | Same | Start in AWS instead of at that address |
| Admin, Claude Platform on AWS | Same | Claude Console sign-in from AWS with the **Admin** role, then **Open Verification Portal** on the Grants or Programs page (https://platform.claude.com/settings/grants) |
| Developer on their own machine | Run the check | CLI sign-in, developer role or higher |
| Automated workload | Run the check | Workload Identity Federation token with the `workspace:developer` scope, developer role or higher |

Two requirements don't belong to a single person.

**Legacy ZDR.** A platform that separates eligible traffic from other traffic by workspace needs Legacy ZDR. Confirm whether you have it before committing to that design.

**A compatible Claude Code setup.** Claude Code can write the eligibility code when a developer runs `claude update` and then enters `/claude-api customer-zdr-eligibility` in the repository that builds the requests. Check how your developers reach Claude Code, because three setups rule the prompt out: running through a cloud platform, running through a Claude apps gateway, and having telemetry turned off. Developers who use the prompt must keep end-customer names and Anthropic's eligibility list out of Claude Code.